Switching on a pre-release Claude API feature from Java takes two changes to a message request. The feature has a beta header, and that header goes into the message parameters through the builder method `.addBeta()`, for example `.addBeta(AnthropicBeta.CONTEXT_MANAGEMENT_2025_06_27)` for context editing. The request itself is then sent through the client's beta entry point, so the call reads `client.beta().messages().create(...)`. In the Anthropic Java SDK, `beta()` reaches most beta API features, though not necessarily all of them.